Before launching a wedding seating-chart planner, a solo developer tried to cut costs by trimming the guest-list prompt word by word. A quick calculation showed she was working on the smallest item.

Her planner uses Claude Opus 5.5 with thinking, so Claude reasons before answering, and those tokens are billed as output. The rates in USD are $4 per million input tokens and $20 per million output tokens. For one request:

| Part | Tokens | Billed as | Cost in USD |
| --- | --- | --- | --- |
| Prompt | 2,000 | Input | $0.008 |
| Thinking | 3,000 | Output | $0.06 |
| Answer | 500 | Output | $0.01 |

Thinking accounts for $0.06 of the $0.078 total, the largest share. It also carries forward: when the couple asks to move an aunt to another table, those 3,000 thinking tokens return as input, together with the prompt and the answer.